**Q: To scale the Chat SDK × Claude Managed Agents quickstart across several server instances, moving state to Redis is all it takes, correct?**

Redis covers only half of it. Multiple instances need two things.

First, swap `createMemoryState()` for `createRedisState()` and set `REDIS_URL`, so that the Chat SDK's message dedup holds across instances.

Second, route each conversation to a single instance with sticky sessions on the conversation ID. The turn serialization in `src/managed-agents.ts` is process-local, so one instance knows nothing about another's turns. If two instances stream the same Managed Agents session, each of them posts every reply.